Structured outputs are eligible for Zero Data Retention (ZDR) on Claude Platform with a qualification, and restrictions apply to Covered Models. Prompts are not stored, and neither are Claude's outputs. The JSON schema is the single item that gets cached, and it is kept for up to 24 hours since last use. Strict tool use (`strict: true` on tools) falls under the same terms because it uses the same grammar pipeline.